An import job at a veterinary clinic chain crashes on a row whose project field is empty. The developer assumed that every line of Claude Enterprise spend would have both a claude.ai project and a cost code.

A Usage and Cost Analytics API report grouped by both project and project tag (a label such as `cost_code` = `CC-4410`) has one row for each project-and-value combination that has usage or cost. `null` marks usage with no project or no tag value. With names shown in place of project IDs, a month can look like this:

| Project | `cost_code` | Cost (USD) |
| --- | --- | --- |
| Market analysis | `CC-4410` | $864 |
| `null` | `null` | $500 |
| Contract review | `CC-4410` | $300 |
| Office move | `null` | $150 |

The import should accept `null` in either column, since those rows carry real cost. The grouping is in beta (header `analytics-usage-cost-2026-08-24`).